**`betaStandardSchemaTool`**

`betaStandardSchemaTool` is a beta tool helper of the Anthropic TypeScript SDK. It lets any schema library that implements Standard Schema define a tool's input schema, including Valibot, ArkType, Zod and Effect Schema, among others. One condition applies: when the schema doesn't implement `~standard.jsonSchema`, the `jsonSchema` option must be passed. The helper `betaStandardSchemaOutputFormat` follows the same rule.

```ts
import { betaStandardSchemaTool } from '@anthropic-ai/sdk/helpers/beta/standard-schema';
```